**Should the bucket details in the Claude Console's Connect storage form describe something that already exists in my AWS account? I'm setting up EFS for the first time.**

They describe a bucket that you will create. For customer-owned storage in Enterprise Frontier Safeguards (EFS, in beta), open the **Connect storage** dialog, select **Amazon S3**, and click **Continue**. Then enter three values:

* The AWS account ID where you'll create the bucket.
* The AWS region where you'll create it.
* The name you'll give it, under **New bucket name**.

The name has one restriction to remember: don't reuse the name of a bucket that you already own. Sign in to the Anthropic organization whose workspaces will use the bucket before you start the dialog.